Echoing only the text of a streamed Claude API reply in PHP takes a two-part test on every event in `foreach ($stream as $event)`. The first part asks what kind of event arrived, and the second asks what kind of fragment its `delta` property holds. For a stream from `$client->messages->createStream` in Anthropic's PHP SDK, v0.5.0 or newer, the condition reads `$event instanceof RawContentBlockDeltaEvent && $event->delta instanceof TextDelta`, and once it passes, `echo $event->delta->text;` prints the fragment. The two classes are imported as `Anthropic\Messages\RawContentBlockDeltaEvent` and `Anthropic\Messages\TextDelta`.